Certain channels can't be removed from Claude Tag through Terraform, so an organization owner does it in claude.ai after you release the channel from Terraform's management. The cause is a channel setting that blocks removal through the Claude Tag API (beta, Claude Enterprise organizations only), and turning Claude off doesn't lift the block. You can recognize the situation from the response to the attempted removal of `anthropic_beta_claude_tag_slack_channel`: a `400` error that carries no error code.